Priority Tier is an Anthropic offering that the company describes as delivering prioritized computational resources for production workloads. Anthropic invites interested customers to meet with its AI experts through the contact-sales page at claude.com/contact-sales/priority-tier. According to Anthropic, those experts will help customers with three things: optimizing costs, eliminating capacity concerns, and achieving more predictable availability during high-demand periods.